**Q: I want to block scheduled tasks in Claude Code. I assume turning them off only prevents new ones, and whatever is already scheduled carries on?**

That assumption is wrong: existing tasks stop as well. Setting the environment variable `CLAUDE_CODE_DISABLE_CRON` to `1` disables session-scoped scheduled tasks in Claude Code. The `/loop` skill and `CronCreate` become unavailable, and any already-scheduled tasks stop firing, including tasks that are already running mid-session.

```json
{
  "env": {
    "CLAUDE_CODE_DISABLE_CRON": "1"
  }
}
```

That block goes in a `settings.json` file such as `~/.claude/settings.json`. If you rely on a `/loop` that is currently active, expect it to stop firing once the variable is in effect.